Sherif Mansour, Head of AI at Atlassian, described the company's next challenge in Anthropic's Atlassian case study: "We're good at building UIs for humans. The next muscle is making sure those capabilities are usable by agents as well. How do I make sure agents are an equivalent customer of our software?" The case study says Atlassian's customers want to give agents consequential, repeatable work, such as reviewing incoming contracts as a first line of defense, triaging support tickets and surfacing new sales leads. Work of that kind sets a higher bar than chat.